`computer_toolset_20260801` is the Claude API computer use toolset, through which Claude operates a desktop while the application runs every call. It expects each screenshot and zoom image that the application returns to be within the model's image size limits already. The toolset accepts no display dimensions, and the API performs no downscaling on the application's behalf. A `tool_result` block, which carries the outcome of a call back to Claude, is rejected with a validation error when its image is oversized.